**Assigning or resolving a Sentry issue through the API**

Assigning a Sentry issue to a team first needs the numeric team id, found with `GET /api/0/organizations/{org}/teams/`. That id goes into `assignedTo` as `team:<team_id>`; a user email works there for a person.

```json
{"status":"unresolved","assignedTo":"team:<team_id>","isBookmarked":true}
```

The same body can hold `statusDetails`, the other booleans `hasSeen`, `isSubscribed` and `isPublic`, and a `status` of `resolved`, `resolvedInNextRelease` or `ignored` instead. The `sentry-api` skill reference in Anthropic's claude-tag-plugins repository gives the endpoint for this as `PUT /api/0/organizations/{org}/issues/{issue_id}/`.